The Merchkit plugin for Claude, a product catalog plugin in the Claude marketplace, provides four tools named for entities and two named for jobs:

```
create_entity
get_entity
list_entities
update_entity
get_job
list_jobs
```

Its tool list also includes five tools named for variants, references, completeness, channels and events:

```
list_variants
get_references
get_completeness
list_channels
list_events
```